**Q: I heard Anthropic's GitHub has something that helps Claude with Zoom development. What is it, and does it cover apps that everyone in a meeting uses together?**

That is the Zoom plugin, kept in Anthropic's `knowledge-work-plugins` repository on GitHub under `partner-built/zoom-plugin`. It is a Claude plugin for planning, building and debugging Zoom integrations. Its README says it helps choose the right Zoom surface, shape implementations, debug failures and route into the right Zoom references.

Shared in-meeting apps are covered too. The plugin's `zoom-apps-sdk` skill includes an example guide on Collaborate mode, the Zoom Apps feature for real-time shared app state across meeting participants. The guide is at `skills/zoom-apps-sdk/examples/collaborate-mode.md` inside the plugin directory.